# Claude as a Foundation Models provider

Apple's Foundation Models framework defines a `LanguageModel` protocol for models and a `LanguageModelSession` API for talking to them. Claude for Foundation Models, Anthropic's Swift package `ClaudeForFoundationModels`, conforms Claude to that protocol, which makes Claude available to an app as a server-side language model. The session API is the one used for Apple's on-device model, and `respond(to:)`, streaming, guided generation and tool calling behave the same way with Claude behind the session.

## Status and prerequisites

The package is in beta. It is built on the server-side language model API that arrived in Foundation Models with the OS 27 betas, and its APIs may change before general availability. It needs Xcode 27 (beta) and one of iOS 27, macOS 27, visionOS 27 or watchOS 27 (beta). A credential is also required: either an App Attest client ID from the Anthropic console or, for simulator development, an API key.

## The entry point

Everything starts from `ClaudeLanguageModel`, which takes a model and a credential and is handed to a session:

```swift
import FoundationModels
import ClaudeForFoundationModels

let model = ClaudeLanguageModel(
  name: .sonnet5,
  auth: .apiKey(ProcessInfo.processInfo.environment["ANTHROPIC_API_KEY"] ?? "")
)

let session = LanguageModelSession(model: model)
let response = try await session.respond(to: "Plan a 4-day trip to Buenos Aires.")
print(response.content)
```

The `.apiKey` credential suits simulator work. A key bundled in a shipping app can be extracted, so an app should not be released with one.

## Naming the model

The `name:` argument is a value of type `ClaudeModel`. Constants such as `.sonnet5` and `.opus5_5` are compiled into the package, and their names mirror API model IDs: `.opus5_5` stands for `claude-opus-5-5`. A constant also carries the capabilities of its model. When new models appear, package releases add new constants for them.